**Test plan: predicting what Claude sees in an agent loop's message history**

A harness that logs "what the model saw" needs a local predictor for turn-scoped system messages, the Claude Messages API beta feature enabled by `clear_at: "next_user_message"` and the `mid-conversation-system-clear-at-2026-08-21` header. A message *renders* if the model receives its text. It is *cleared* if it remains in `messages` while its text is withheld.

The rule to encode is positional. Any later `role: "user"` message clears it, even one holding nothing but `tool_result` blocks. From that request on, it contributes no text and no input tokens.

```python
def renders(messages, i):
    if messages[i].get("clear_at", "never") == "never":
        return True
    return not any(m["role"] == "user" for m in messages[i + 1:])
```

**Fixture.** Build eight messages:

| Index | Message |
|---|---|
| 0 | user request |
| 1 | assistant tool call |
| 2 | user tool result |
| 3 | turn-scoped reminder |
| 4 | assistant tool calls |
| 5 | user tool results |
| 6 | turn-scoped reminder (same text as 3) |
| 7 | turn-scoped status notice |

**Checks.**

1. Index 3 is cleared, because index 5 is a later user message.
2. Indexes 6 and 7 both render, 6 before 7.
3. The reminder text reaches the model once, not twice. Only copies beyond the last user message are delivered, so repetition does not accumulate.
4. Index 3 is still present in the outgoing array. The harness should never remove earlier copies.
5. The `cache_control: {"type": "ephemeral"}` breakpoint is on the last `tool_result` block of index 5, and neither 6 nor 7 carries one.